# Worked Example: One Liquid Handler Transfer in ASM

Suppose a liquid handler aspirates 26 μL from well 1 of plate 96WP001 and dispenses it into well 2 of plate 96WP002. This example places those values in Allotrope Simple Model (ASM) form by following the Field Classification Guide of the instrument-data-to-allotrope skill, which ships in the bio-research plugin of anthropics/knowledge-work-plugins.

The first decision concerns the operations themselves. Labeling one record "Aspirate" and another "Dispense" would call for a "transfer type" field, and the guide says not to use one. Both operations are instead paired into one measurement that carries source and destination fields.

Next come the wells and plates. They are about the sample being measured, so they go in the `sample document`, the same nested document that holds a sample's ID, name and batch. Ordinarily a well position is stored there as `location identifier` and a plate barcode as `well plate identifier`. A transfer has two locations, so they are written with source and destination prefixes.

The volumes are placed last. The guide treats volume, like absorbance, as a measurement value, and such values sit directly on the measurement document with no nested wrapper around them.

```json
{
  "measurement identifier": "TRANSFER_001",
  "sample document": {
    "source well location identifier": "1",
    "destination well location identifier": "2",
    "source well plate identifier": "96WP001",
    "destination well plate identifier": "96WP002"
  },
  "aspiration volume": {"value": 26, "unit": "μL"},
  "transfer volume": {"value": 26, "unit": "μL"}
}
```

Once the ASM output is saved as `output.json`, the skill's `validate_asm.py` script can check it for nesting issues:

```bash
python scripts/validate_asm.py output.json --reference known_good.json
```